The `anthropics/commerce-agents` reference sets patterns for both UI and sessions. For UI, covered by the commerce-ui-tools skill, each component has its own tool, is filled on the server and emits one `ui` event, replacing components parsed out of text; see `commerce_common/presentation.py` and the shopping or merchant role's `enrichment.py` and `tools/presentation.py`. For sessions, `examples/demo_common/sessions.py` shows the principal bound at session start and state saved with the session, instead of a user id carried in the request and state rebuilt per request.